A developer who hosts an MCP server with no authentication needs a way to keep abusive traffic from draining it. Anthropic's guidance on that problem is titled "Abuse protection for authless hosted servers". It is kept as the file `abuse-protection.md` among the references of `build-mcp-app`, the skill that adds interactive UI widgets rendered inline in chat. That skill belongs to the `mcp-server-dev` plugin in the anthropics/claude-plugins-official repository on GitHub.